Unstated ownership and third-party ownership led to the same tendency in Claude Fable 5.2. In Anthropic's testing on small coding tasks, a prompt that never said whose code base it was, or one that presented it as another person's, usually got additions to the structure already in place. The model tended to work that way even when the additions repeated code that existed elsewhere. Claude Fable 5.2 pays close attention to who owns the code it is working on.